The clinical-trial-protocol skill from Anthropic's anthropics/healthcare repository describes monitoring reports and central monitoring in protocol Section 10.7. After each visit the monitor prepares a monitoring visit report, which is submitted to the sponsor. The site receives the findings and responds to any issues, and corrective actions are followed up. Central monitoring is remote, real-time review of electronic case report form (eCRF) data. It is risk-based, focusing on key data points, and it applies statistical methods to detect outliers, unusual patterns and potential fraud.